**Six years for one record, no default for another**

An administrator might assume that a Claude Tag transcript lasts as long as Activity Feed data. The two are treated differently. Transcripts from Claude Tag and from Cowork in the cloud, known as remote session transcripts, carry no default retention period, whereas the Activity Feed holds its data for 6 years. Neither rule comes from a Legacy ZDR (legacy zero data retention) or HIPAA arrangement. Both belong to the separate retention model for data accessible through Anthropic's Compliance API.